**Q: Zoom Video SDK, Windows, C++. Video freezes. Why?**

The likely reason is that your program is not processing Windows messages. That is the cause given for video freezes by the video-sdk/windows skill in the partner-built Zoom plugin (`anthropics/knowledge-work-plugins`), and its fix is to add a message pump, code that processes pending Windows messages, to the main loop.

A missing Windows message loop also appears in the skill as the reason SDK callbacks don't fire, a problem it attributes to the missing loop in "99% of issues". The skill marks its guide `troubleshooting/windows-message-loop.md` as critical.